A freelance app developer pastes some program output and a few screenshots into a chat, asks an AI model to design a new feature, and is disappointed by what comes back. He asks whether others got a good design that way.

The designer who built Claude Design did not. Nate Parrott, a product designer at Anthropic, was working on Claude Code for VS Code when he first tried it, after Opus 4.5 arrived in November 2025. Claude Code runs in the terminal, where everything is text, and his first attempt treated design the same way. He copied output into Claude, added screenshots and asked, "Here's a feature we want to add. Why don't you design it?" He reports that the results weren't good. He then spent a month or so, as a side project, looking for ways to improve Claude's design output, and eventually turned to HTML.